A logistics startup runs an agent that plans delivery routes inside an Anthropic cloud sandbox with tightly controlled network access. One of the agent's helper scripts talks to Claude's API directly, and some of those requests have started coming back as errors.

The startup is using Claude Managed Agents, which is in beta under the header `managed-agents-2026-04-01`. In Managed Agents, the Claude API rejects some calls that originate in cloud sandboxes configured with `limited` networking. The rejection is tied to the call coming from such a sandbox, so the way to keep it working is to make it from somewhere else.

The team goes through the code that runs in the sandbox, finds the Claude API calls that the restrictions affect, and moves them out of the sandbox, for example into the route planner's own backend service.